**Q: Skills are just markdown instructions, so there's no harm in my agent auto-loading whatever it finds in a repo's skills folder, right? I was going to load everything on startup.**

There is a risk. Project-level Agent Skills, the ones found relative to the working directory, come from the repository being worked on, and that repository may be untrusted. A freshly cloned open-source project is a typical example. If your client loads its skills unconditionally, the repo can silently inject instructions into the agent's context.

Consider gating project-level skill loading behind a trust check: load those skills only if the user has marked the project folder as trusted. Until the folder has been marked that way, your client leaves the repository's skills unloaded.